**Going by the name, I take it the Playground plugin's data-explorer template only handles SQL. Correct?**

SQL is only one of four areas listed for it. The `data-explorer` template in Anthropic's Playground plugin is for data and query building, and it covers SQL, APIs, pipelines and regex (regular expressions). Someone working out a regular expression or a pipeline is within its scope just as someone composing a SQL query is. The template is one of four included in the playground skill. It follows the usual playground form, a single HTML file in which the user adjusts controls, sees a live preview, and copies the generated prompt back into Claude.